Agent versioning in Claude Managed Agents means an agent is created once and then referenced by its ID. The `version` number starts at 1 and increments with each update that changes the config, while a no-op update returns the existing version. On an update request, `version` is optional. Passing the current version makes it a concurrency guard, and a mismatch returns a 409. Omitting it applies the update unconditionally, so the last write wins.